Step 4 of the clinical-trial-protocol skill, a Claude Code skill in Anthropic's healthcare plugin (GitHub repository anthropics/healthcare), is titled Clinical Protocol Operations and Statistics. Its sample size calculation is interactive, so it requires input from the user. The step also limits its scope: it stays within output token limits by focusing only on Sections 8-11 of the protocol.